# FAQ: Adding the Anthropic Go SDK to a Shared Repository

**Which Go toolchain does the build need?**
Go 1.25 or later. The Anthropic Go SDK, the library that lets Go applications call the Claude API, requires Go 1.25+, so developer machines and CI images should both meet that version.

**What command adds the dependency?**

```bash
go get github.com/anthropics/anthropic-sdk-go/v2
```

**The import path ends in `v2`. What do we call the package in code?**
The package name is `anthropic`. Client options live in a separate package, `option`:

```go
import (
	"github.com/anthropics/anthropic-sdk-go/v2" // imported as anthropic
	"github.com/anthropics/anthropic-sdk-go/v2/option"
)
```

**How is the client configured?**
Through functional options, which are values from the `option` package passed as arguments to `anthropic.NewClient`. `option.WithAPIKey` is the one that supplies the key:

```go
client := anthropic.NewClient(option.WithAPIKey("my-anthropic-api-key"))
```

**Does the key have to appear in our code?**
No. When `option.WithAPIKey` is absent, the key defaults to `os.LookupEnv("ANTHROPIC_API_KEY")`. A bare `anthropic.NewClient()` therefore picks up whatever the `ANTHROPIC_API_KEY` environment variable holds.

**Our CI uses a service account key scoped to the organization. Is the key enough?**
One more piece is needed. With a personal or service account key that is scoped to the organization, the request must carry the workspace ID in the `anthropic-workspace-id` header.

**How do we cancel a request?**
With a Go context. Request methods such as `client.Messages.New` accept a `context.Context` as their first argument, and cancellation in this SDK is context-based. Short examples often pass `context.TODO()`, while application code can pass the context that it already has.